MCP's Security Best Practices documentation is informed by a catalogue of attack surfaces tied to authorization, including redirect handling, audience mismatch, confused-deputy, and token confusion. Building that catalogue is the threat modelling input of the Model Context Protocol's Authorization Interest Group. Account-linking risks, issuer validation, and token-audience confusion lie on the line between this group and the Security Interest Group.